**Original and linked accounts for Claude Sonnet 5.6 reasoning**

The account that produced a Claude Sonnet 5.6 thinking block (a block that records the model's reasoning) determines where the block works: in that account or in one linked to it. Sent from any other account, the block is dropped by the Messages API. Replay each stored conversation through its original account. Applications arriving from Claude Sonnet 5, Claude Sonnet 4.6, Claude Sonnet 4.5, Claude Sonnet 4 or Claude Haiku 4.5 meet this restriction as a new behavior.